A forum's spam filter makes one tiny Claude API call per comment. On the Start tier with Claude Haiku 4.5, it gets 429 errors once comments pass 1,000 a minute, with token usage still low. The constraint is requests per minute (RPM), which differs between model rows:

| Rows | Start | Build | Scale |
| --- | --- | --- | --- |
| Claude Opus 5.6/5.5, Sonnet 5.6/5.5, Haiku 5.5 | 4,000 | 10,000 | 13,000 |
| Claude Opus 5, Opus 4.x, Sonnet 5, Sonnet 4.6, Haiku 4.5 | 1,000 | 5,000 | 10,000 |

Each row has its own limit, and Opus 4.x means Opus 4.8, 4.7, 4.6, and 4.5. Moving the filter to Claude Haiku 5.5 lifts its Start ceiling from 1,000 to 4,000 RPM. The developer should shift heavy traffic gradually, because each model has a ramp limit on how fast token usage can grow.